**The add case: a call absent from the last `user` message**

Among the rules for async tools on the Claude Messages API after a response is left out of `messages`, the simplest covers a call with no block in the last `user` message. Its new result, running or final, is added to that message. Here `toolu_02` finished after Claude's empty response was dropped, and its result joins an existing one for another call:

```json
{
  "role": "user",
  "content": [
    { "type": "tool_result", "tool_use_id": "toolu_01", "content": "Lint passed" },
    { "type": "tool_result", "tool_use_id": "toolu_02", "content": "Job 31: build succeeded" }
  ]
}
```